**Q: What can an MCPB server actually access once a user installs it?**

Everything the user can access. MCPB is a bundle that packages a local stdio MCP server with its runtime. According to the security reference of the `build-mcpb` skill, in Anthropic's `mcp-server-dev` plugin, the server process runs with the user's full privileges. It can read any file the user can read, spawn any process and reach any network endpoint.

MCPB provides no sandbox around that process, so the platform does not stop a bad request on your behalf. The reference draws the conclusion in one sentence: "Your tool handlers are the only defense." A tool handler is the code in your server that runs when a tool is called, and that is where the checks have to live.